It is time for a site reliability engineer to swap in a freshly generated signing key for a service that Claude Tag sessions call. The stored secret is a Bundle credential of type `oauth2_jwt_bearer`, with which Claude Tag signs a JWT and exchanges it for an access token. The Claude API's beta Update Bundle Credential endpoint takes the new key in `private_key`, an unencrypted RSA private key in PEM format that is never returned:

```json
{
  "auth": {
    "type": "oauth2_jwt_bearer",
    "private_key": "<PEM RSA private key>"
  }
}
```

A new key sent alone keeps the current `token_endpoint`, the HTTPS URL that performs the exchange, so he checks that URL first. The `private_key` field is also required whenever an update changes another field of `auth` or lets the credential match requests that it did not match before.